**Finding the settings of a Claude request in a trace**

To see which effort setting a traced Claude Messages API request used, look at its Anthropic Python SDK span for `gen_ai.request.reasoning.level`. It is absent when no effort was set. The same condition covers sampling (`gen_ai.request.temperature`, `gen_ai.request.top_p`, `gen_ai.request.top_k`), streaming (`gen_ai.request.stream`), and the attributes `anthropic.thinking.type` and `anthropic.beta`: each is written only if you set it. A plain call for `claude-sonnet-5-5` with a limit of 100 tokens shows just `gen_ai.request.model = claude-sonnet-5-5` and `gen_ai.request.max_tokens = 100` from this group. These OpenTelemetry spans are beta and may change.